An error that says the model ID is not accepted, or a rejection over a setting the application never wrote, can point to middleware during a Claude Opus 5.6 migration. Either outcome is possible when the installed release of a tool adjusts requests by model ID and has no knowledge of `claude-opus-5-6`. To avoid both, confirm that the framework or gateway release recognizes the Claude Opus 5.6 ID.